Checkatrade Express options are fixed-price jobs that Claude can surface when the Checkatrade plugin is in use. They apply to common, straightforward work: boiler servicing and repair, gas safety certificates (CP12), central heating maintenance, and basic plumbing or electrical work. For these jobs Claude can show the fixed-price options in addition to the plugin's ranked results for local UK tradespeople.